The Claude SDKs lack the `auth` and `agent_token_header` fields, which make a self-hosted Claude Managed Agents server send an agent's signed identity token to an MCP server. SDK code has two routes: attach the field to the MCP server entry as an extra field, or send the request as plain JSON. The Python, TypeScript, Go, Java, PHP and Ruby SDK pages show how to send extra fields. Where a page shows them only at a request's top level, pass `mcp_servers` itself as the extra field, with the whole list and the identity field inside its entry.